Setting expectations and reducing anxiety is the aim of text shown during a loading state. For onboarding, the approach is "Progressive disclosure, one concept at a time", and for tooltips the standard is "Concise, helpful, never obvious". These three short patterns appear among the copy patterns of ux-copy, the skill for writing and reviewing interface text in Anthropic's Design plugin.